# Questions from teams building coding agents on Claude Opus 4.8

**Our loop injects "After every 3 tool calls, summarize progress." Is that still needed?**
Try removing it. Claude Opus 4.8 gives the user more regular and higher-quality updates across a long agentic trace (an extended run of tool calls and responses), so scaffolding that forces interim status messages may no longer be worth keeping.

**We removed it, and the updates are longer than our sidebar can show. Should the forced summary go back in?**
Describe the update you want instead. When the length or contents of Claude Opus 4.8's user-facing updates do not suit the product, say explicitly in the prompt what an update should look like, and provide examples.

**Why does the agent read ten files itself when we gave it the ability to delegate?**
A subagent is a helper agent that the main model starts to handle part of the work. Claude Opus 4.8 tends to spawn fewer of them by default. Prompting steers this, so tell the model when delegation is desirable. A toy example for coding:

```text
Do not spawn a subagent for work you can complete directly in a single response (e.g. refactoring a function you can already see).

Spawn multiple subagents in the same turn when fanning out across items or reading multiple files.
```

**We asked for a docstring on one function, and its neighbors were left alone. Is that a bug?**
It is expected. Claude Opus 4.8 reads prompts literally and explicitly, particularly at lower effort levels (the effort parameter trades capability for speed and cost). It does not silently carry an instruction from one item over to another, and it does not infer requests you didn't make. Name the scope: ask for docstrings on every function in the file, not just the first one.